**`PreToolUse` input for a Bash command**

`PreToolUse` is a Claude Code hook event that fires on tool calls inside the agentic loop, apart from `EndConversation` calls. Besides the common input fields, its JSON has three event-specific fields: `tool_name`, `tool_input` and `tool_use_id`. This excerpt shows what a command hook reads on stdin for a Bash command, with some common fields left out:

```json
{
  "session_id": "abc123",
  "cwd": "/home/user/my-project",
  "hook_event_name": "PreToolUse",
  "tool_name": "Bash",
  "tool_input": {
    "command": "npm test",
    "description": "Run test suite",
    "timeout": 120000,
    "run_in_background": false
  },
  "tool_use_id": "toolu_01ABC123..."
}
```